# The "Not used recently" header in Claude Code's `/plugin` panel

**Not used recently** is a header on the **Installed** tab of the `/plugin` panel, which a user opens at the Claude Code prompt. An enabled marketplace plugin that the user installed is moved beneath it once it has gone unused for at least 14 days and 10 sessions. Opening that plugin's details also reveals a last-used time. One organization setting removes both signals: when the user's organization sets `strictKnownMarketplaces`, Claude Code displays neither the header nor the last-used time.